**The error stops, and then connections end**

Suppose scheduled token renewals keep returning `invalid_grant`, an admin picks a new workspace for the app, and the next renewal ends a customer's connection. That sequence follows from archiving the earlier default workspace of a Linked billing app too soon. Linked billing is in beta, and the default workspace is where requests with customers' own access tokens run. Renewals for that workspace's customers must be halted at once. Everyone who held a refresh token then has to link again, once the new default workspace has been chosen.